# Annotated Prompt: Editing a Legacy Instruction Line by Line for Claude 4.6

A team has an internal assistant that builds small web tools. Its prompt was written for an earlier Claude generation and is now moving to a Claude 4.6 model through the Claude API.

```text
Do not be lazy. Be extremely thorough and use your tools at every opportunity.
Build a page for browsing our product catalog.
```

**Line 1: reduce it.** This is anti-laziness prompting, meant to push an older model toward more thoroughness and heavier tool use. Because Claude 4.6 models are more proactive, they might overtrigger on such instructions. The team cuts the line.

**Line 2: make it specific.** Prompts for current Claude models should describe exactly what the output should contain. Animations and interactive elements need an explicit request when they are wanted, and this line mentions neither.

**Missing: a quality modifier.** Wording that asks for more quality and detail can improve the output. The standard illustration extends "Create an analytics dashboard" with two sentences: "Include as many relevant features and interactions as possible. Go beyond the basics to create a fully-featured implementation." The team borrows them.

```text
Build a page for browsing our product catalog. Show products as a grid of cards
with a name, price, and image. Add interactive filters for category and price,
and animate the cards when the filters change.
Include as many relevant features and interactions as possible. Go beyond the
basics to create a fully-featured implementation.
```

The revised prompt drops the pressure on tool use and adds a description of the layout, named interactive features, a named animation, and the modifier.